**pdf skill, structure-based filling: how is a text entry box computed?**

It is derived from the label positions that `extract_form_structure.py` extracted. Approach A (Structure-Based Coordinates) in the pdf skill's FORMS.md, part of the anthropics/skills repository, gives four rules for a text field on a non-fillable form:

- entry x0 = label x1 + 5, leaving a small gap after the label
- entry x1 = the next label's x0, or the row boundary
- entry top = the same as the label's top
- entry bottom = the row boundary line below, or label bottom + row_height

The sample "Last Name" field shows the first and third rules at work, since 87 + 5 gives 92 and both boxes have a top of 63:

```json
"label_bounding_box": [43, 63, 87, 73],
"entry_bounding_box": [92, 63, 260, 79]
```